**How to filter page requests in a TypeScript Playwright driver for Claude**

These steps apply to the beta browser toolset in Anthropic's TypeScript SDK, where your driver class operates the browser for a supported model such as `claude-sonnet-5-5`.

**1. Keep the URL rules in one function.** The `urlPolicy` option is the function the SDK calls before `navigate`. Have it delegate to a test that the driver can also call. This one is an example and needs more work for production:

```typescript
const ALLOWED_HOSTS = ["example.com", "iana.org"];
const SCHEME_PREFIX = /^[a-z][a-z0-9+.-]*:/i;

function isAllowed(url: string): boolean {
  if (url.toLowerCase() === "about:blank") {
    return true;
  }
  const withScheme = SCHEME_PREFIX.test(url) ? url : `https://${url}`;
  const parsed = URL.parse(withScheme.replaceAll("\\", "/"));
  const host = parsed?.hostname ?? "";
  const listed = ALLOWED_HOSTS.some((name) => host === name || host.endsWith(`.${name}`));
  return (parsed?.protocol === "http:" || parsed?.protocol === "https:") && listed;
}
```

**2. Register a request hook.** Playwright runs the hook ahead of each request on the browser context. Calling `isAllowed` there avoids writing the rules twice:

```typescript
await context.route("**/*", (route) =>
  isAllowed(route.request().url()) ? route.continue() : route.abort("blockedbyclient")
);
```

**3. Cover the hook's blind spots.** It misses requests from service workers, the hops of a redirect, and WebSocket handshakes. Block service workers, and inspect the other two with a hook that can observe them.

**4. Translate WebSocket schemes first.** Because `isAllowed` accepts only `http:` and `https:` URLs and `about:blank`, it rejects any `ws://` or `wss://` address. Rewrite `ws://` as `http://` and `wss://` as `https://` before the check.

**5. Add network enforcement.** Some browser requests stay invisible to interception, and the URL policy has no view of the address a hostname resolves to. An egress policy, meaning outbound rules that the browser container's network enforces, closes both gaps.